A startup's part-time CFO has a ledger with one inventory account per wallet, but the organization's gains are computed by pooling each asset across wallets. He assumes the ledger must be rebuilt. The tres-erp-rule-suggestions skill in the TRES Finance plugin anticipates this mismatch between the chart of accounts (the organization's list of ledger accounts) and the cost basis mode.

The skill distinguishes by_asset mode, where wallets holding the same asset share one inventory account, from by_wallet mode, where inventory rules use the wallet as the primary condition. It tells Claude that when the chart of accounts structure doesn't align with the cost basis mode, it should always present the option of changing the cost basis strategy to match the existing chart of accounts. According to the skill, this is often the cleanest path. Claude is told to raise it proactively, without waiting for the user to hit the issue.